Auditing a social media profile, benchmarking competitors and recapping a campaign are tasks a user can hand to Claude after supplying it with live engagement, reach and follower data. A Claude marketplace listing names these three tasks as what Claude does with data drawn from the user's analytics account. That listing belongs to the Socialinsider plugin, which covers Instagram, Facebook, TikTok, YouTube, LinkedIn and X.